**`mcp_server_managed_auth_issuer_registered`**

`mcp_server_managed_auth_issuer_registered` is a Claude Compliance API activity type, listed by `GET /v1/compliance/activities`. It records an administrator asking an MCP server's authorization server to trust an identity issuer for the organization's enterprise managed authorization, also called auto-connect. Despite its name, it does not imply success: it is written whether the server accepted, refused or gave no clear answer. Most attempts that ended before Claude tried to send the request go unrecorded, for example when the administrator declined at the authorization server's sign-in page. Rarely, an attempt that got further is also missing.